**Calling Claude from a comment, an assignment or a label**

Someone working on a GitHub issue or pull request can bring Claude in by writing `@claude` in a comment, by assigning the issue to the claude user, or by applying a label. Any of these works provided the workflow step has no explicit `prompt`; supplying one switches the action to agent mode instead. When Claude Code Action starts in response to one of these three signals, it is running in tag mode, which its Experimental Features documentation also calls Interactive Mode.